Someone typing on-chain wallets into Tres Finance by hand pastes pipe-separated lines in the form `Name | Address | Network | Tags (optional)`, for example:

```
Treasury Hot | 0xABCD...1234 | ETHEREUM | defi,treasury
Cold Storage | bc1q...xyz | BITCOIN |
```

No HTML widget is shown for this input. An approximate network name is acceptable, since Claude fuzzy-matches it to the right value of the TRES `ParentPlatform` enum. This is the manual-entry option of Step OC-2 in tres-wallets-upload, a skill of the TRES Finance plugin for Claude Code.